**My JSON-RPC library happily sends `"id": null`, and plain JSON-RPC permits it. So that's fine for MCP requests too, isn't it?**

It isn't. The Model Context Protocol (MCP), specification version 2026-07-28, is stricter than base JSON-RPC on this point and sets three rules for request IDs:

1. A request MUST include an ID, and it has to be a string or an integer.
2. The ID MUST NOT be `null`.
3. The ID MUST NOT match that of any other request the same sender has issued and is still awaiting a response for.

The third rule concerns outstanding requests. If your client has sent a request with ID `7` and no response has arrived, no other request from your client can use `7`. Configure your library to assign a string or integer ID that differs from all unanswered ones.